The median response time of a concert-ticketing assistant improved once its developer began loading the fan's orders ahead of the first Claude API call. Fans nevertheless say that the chat window stays blank for longer at the start.

This technique is prefetching: running a task's predictable first tool calls in the application and putting their results in the first user turn. A median alone does not test it properly. The slow tail, meaning the longest waits, should be measured alongside the typical one.

A third measurement may explain the complaint. With the data already present, the first call may think before it produces its first output. When someone is waiting on that moment, as these fans are, the developer should also check time to first visible output, comparing versions with and without the prefetched orders.